**Checking travel spending against an employee's actual budget**

An employee who spends more than the standard $5,000 quarterly travel limit may have a custom exception, so the Claude Cookbook's November 2025 expense example needed each person's actual limit. `claude-sonnet-4-6` handled the comparison in Python within the code execution environment, using Programmatic Tool Calling (PTC) on the Claude API. Its script pulled the limit out of the parsed tool result and set it against the employee's travel total:

```python
actual_budget = budget_info['travel_budget']
```

The value came from the example's mock tool `get_custom_budget`, whose only input is a `user_id`, as in `{"user_id": "ENG007"}`.